A solutions consultant gets a question nobody at his company seems to have written down: how a customer with an unusual setup should stage a migration. Docs, tickets, chat and the web offer no direct answer, yet he needs something to reason from.

For this case the customer-research skill in Anthropic's customer-support plugin defines Tier 5, inferred or analogical evidence, the last of its five source tiers. Claude is to use it when direct sources don't yield answers. It draws on three things: similar situations, meaning how similar questions were handled before; analogous customers, meaning what worked for comparable accounts; and general best practices, meaning industry standards and norms. The skill rates this tier's confidence as Low and says to "Clearly flag as inference, not fact", so the consultant can see that the result is reasoning by analogy.